You installed Claude, but a Google Sheet that was already open shows no sign of it. That is expected, because files opened before an install do not show new extensions until they are reloaded. Should a reload not help, verify that the signed-in Google account is the one the install was made for, then have your Google Workspace admin confirm installation or allowlisting. Typing "Claude" after pressing Alt+/ (Option+/ on Mac) locates the beta Claude for Google Workspace entry, which lives in the Extensions menu.